**Pre-launch checklist for Claude API tool definitions**

Run through these items for every tool before an application that uses Claude API tool use goes live. Each one heads off a known symptom or request error.

- [ ] **Each description states when to use the tool.** A calendar app with `find_event` and `list_events` can describe both accurately and still leave the choice between them open. Ambiguous descriptions are the likely cause when Claude picks tool A and you wanted tool B, so write down the circumstances that separate them as well as the function of each.
- [ ] **Parameter types are unambiguous.** Wrongly typed arguments usually point to an unclear schema. Two remedies exist: `input_examples`, or `strict: true`. The second applies only to schemas within strict mode's supported subset.
- [ ] **Enums are no larger than needed.** Values from outside an enum suggest that strict mode is absent or that the list is too long. Trim the list, or show valid choices through `input_examples`.
- [ ] **Strict tools have no lookahead or lookbehind in `pattern`.** An expression such as `(?<!x)abc` contains a lookbehind, and in a strict tool it causes `Invalid regex in pattern field: ...`. Syntax errors trigger the same message. Remove the lookarounds and repair the syntax.
- [ ] **Something loads without deferral.** Setting `defer_loading: true` leaves a tool for tool search to load later. Applied to all tools, it makes the request fail with `At least one tool must have defer_loading=false`. Take the setting off at least one tool, and confirm that the tool search tool is never among the deferred ones.